**OAuth 2.0 JWT bearer credential type in Claude Tag**

**OAuth 2.0 JWT bearer** is a credential type for Claude Tag custom connectors, which connect services that aren't in the **Add a connector** list. It fits APIs, Salesforce among them, that exchange a JWT signed with your private key for an access token. Its **Private key (PEM)** field takes a PEM-encoded RSA private key without a passphrase, in the format that begins with `---BEGIN PRIVATE KEY---` or `---BEGIN RSA PRIVATE KEY---`.